Whichever artifact is published last is the one the person sees, so a Claude for Manufacturing skill has to finish on the dashboard, register or report page it made. It does this by saving the setup, rates or Open work page beforehand. Sometimes the order is impossible, as on a first run that needs the result's URL for the `## Dashboards` block. The skill then calls `Artifact` action `open` with that URL, or the same call in `mcp__claude-artifacts__*`, and closes with the link. Ending on a memory page is allowed only if saving it was the entire request, under the rule in `shared/replies.md`.